**The Connect storage dialog on two platforms**

The **Connect storage** dialog for Enterprise Frontier Safeguards (EFS, in beta) behaves differently depending on where you use Claude.

| Platform | What happens |
| --- | --- |
| Claude Platform | You select **Google Cloud Storage** as the provider. |
| Claude Models on Google Cloud (Anthropic managed) | No provider is requested, and the number of the project whose organization will use the bucket is already filled in. |

On the second platform, anything else signals the wrong organization. Open the Claude Console from that project to correct it.